**Pointing the Claude apps gateway at a different Bedrock endpoint**

*We reach Bedrock through a VPC endpoint. I assumed `base_url` in the Claude apps gateway config was only for Anthropic upstreams, so am I stuck with the standard Bedrock endpoint?*

You aren't. A `provider: bedrock` upstream in `gateway.yaml` also accepts `base_url`, and there it overrides the bedrock-runtime endpoint for FIPS or VPC-endpoint deployments. This example uses the FIPS endpoint in `us-east-1`:

```yaml
upstreams:
  - provider: bedrock
    region: us-east-1
    auth: {}
    base_url: https://bedrock-runtime-fips.us-east-1.amazonaws.com
```

For your case, put the VPC endpoint's URL in `base_url`. The upstream still has its `region` and its credentials, where `auth: {}` means the AWS SDK's default credential chain. Restart the gateway afterward, since it reads the file once at startup.